**We have far more members than rows in the `user_preferences` response. Where did everyone go, and can I ask about just a few people?**

The default list from the Compliance API's user preferences endpoint (beta, Claude Enterprise organizations only) is filtered. A member appears only if they set `conversation_preferences`, `cowork_global_instructions` or both, and their instructions aren't withheld. Add `include_unset=true` to get every current member; unset values and withheld instructions both come back as `null`.

For specific people, send at most 10 user IDs in `user_ids[]`. That filter works on the default list and on the full one.

```bash
curl --fail-with-body -sS -G \
  "https://api.anthropic.com/v1/compliance/organizations/91012d09-e48b-438e-a489-1bebfd8fa6f9/user_preferences" \
  -H "x-api-key: $ANTHROPIC_COMPLIANCE_ACCESS_KEY" \
  -H "anthropic-version: 2026-10-21" \
  --data-urlencode "include_unset=true" \
  --data-urlencode "user_ids[]=user_01WxYzAbCdEfGhJkMnPqRsTu"
```